**Q: We're on NetSuite. With Anthropic's Small Business plugin, the subsidiary record from `ns_getSubsidiaries` should supply country, currency and financial year end all at once, correct?**

Only two of the three. According to the Small Business plugin's currency and locale rule, the subsidiary record returned by `ns_getSubsidiaries` carries the country and the base currency. The financial year end has a different origin: it comes from NetSuite's accounting-period setup. If the NetSuite connector does not expose that value, the rule tells the skill to ask the owner for it. So a NetSuite business may still be asked when its financial year ends, even though its country and currency were read straight from the ledger.